Forty old sessions belong to a blueprint-review agent at an architecture studio, and all of them still carry tools that were turned off after a risk detection flag. Clearing them all away looks like the quickest cleanup, but several sessions contain annotated files that the designers haven't collected.

Claude Managed Agents gives the administrator two ways to handle each existing session: update its tools or archive it. Archiving is permanent. An archive can't be undone, and an archived session can lose its files.

The studio's administrator interrupts any running sessions and then sorts the forty. Sessions with files that someone needs get their tools updated, and only the sessions that nobody will miss are archived.